**Q: I edit marketing copy for a living, and my worry with AI drafts is the cleanup. What was said about that for Claude at Copy.ai?**

Anthropic's case study on Copy.ai stated that Claude produced high-quality, creative content that minimized the need for extensive editing and revisions. It made two related claims as well: that Claude models were adept at maintaining brand consistency, and that they could uncover creative angles that humans may overlook. The case study said this can completely change how a marketing team approaches its content strategy. These statements date from when Copy.ai, a go-to-market AI platform, was using the Claude 3 models Opus, Sonnet and Haiku.